A freelance translator in São Paulo keeps Claude's menus in Portuguese (Brazilian), but many of her clients write in Italian and German. Before each job she has been switching the menus to match the client's language, believing Claude will otherwise only answer in Portuguese. She can stop doing that. The language setting in the Claude web and desktop apps changes the interface, and it does not restrict the conversation. Even after the setting has been changed, a user can chat with Claude in any language, and Claude converses in the language the user uses. She can leave the interface in Portuguese (Brazilian), type a message in Italian, and Claude will converse with her in Italian.